"Enterprise Transformation with Claude on AWS: Paths to Production" is an on-demand webinar from Anthropic about running Claude on Amazon Web Services (AWS). Its opening position is that there is no single path for doing so. What a company builds depends on three things: what its compliance team needs, what its engineers are already using, and how many people across the company need access. The webinar then walks through the multiple ways of getting Claude into production on AWS.